# Design note: rolling out variance commentary to a finance team with Claude

**Goal.** One analyst has a working process in Claude for explaining budget variances. The aim is for a reviewer to check the draft, for the process to be proven repeatable, and for financial planning and analysis (FP&A) to adopt it.

**Stage 1: review the draft.** The commentary lives in Claude Docs. It goes to the controller only after its figures agree with the budget-vs-actuals export. The analyst then clicks **Share** and gives the controller edit access. With that access, the controller can either rewrite a sentence personally or ask Claude to do it by leaving a comment with **Send to Claude** checked.

**Stage 2: prove the skill.** The request has been saved as a skill, a written procedure for one task, named `variance-commentary`. To test it, the analyst opens a fresh chat in the project that holds the team's files, types `/variance-commentary`, and picks the same month and cost center as the original. Because the inputs match, the two drafts can be compared directly. After the following close, the new export is added to the project and the skill is run again.

**Stage 3: share the skill.** Sharing packages the process, so FP&A analysts can apply it to their own cost centers and get commentary that follows the same format.

**Constraints on stage 3.**

- The organization needs a Team or Enterprise plan.
- Skill sharing must not be turned off for the organization.
- Colleagues are able to turn on a shared skill and run it, but they can't change it.